"Can't check this email's label" is the title of a Claude for Outlook screen. When it says "This Outlook client doesn't support Microsoft Graph sign-in", the organization requires a sensitivity label check that this Outlook client cannot run. The screen has no "Continue without mailbox access" option, and Try again will not help. To use Claude on that email, update Outlook or use Outlook on the web.